A model can be retired on one platform while others continue to offer it. On February 19, 2026, Claude API requests for `claude-3-5-haiku-20241022` began returning errors, while Amazon Bedrock and Google Cloud kept the model available. The model in question is Claude Haiku 3.5. Its recommended successor is Claude Haiku 4.5, and the External Researcher Access Program accepts requests from researchers who want continued access.